**Style guide entry: naming memory operations in cross-team tickets**

Teams that call Claude Managed Agents memory stores (beta) from several languages tend to talk past each other, because one HTTP operation has different spellings. This entry fixes the vocabulary. A memory is one entry in a store, identified by an ID and located at a `path`.

**Say "create" only for new memories.** It means `POST /v1/memory_stores/{memory_store_id}/memories`, which places a memory at the given `path` and does not overwrite. A ticket that asks to "create over the old note" is asking for the wrong call.

**Say "update" for any change to a memory that exists.** It means `POST /v1/memory_stores/{memory_store_id}/memories/{memory_id}`, so the ticket should quote the memory ID.

**Translate Go names.** A Go developer's `client.Beta.MemoryStores.Memories.New()` is a create, and `.Get()` is a retrieve. C# developers write `client.Beta.MemoryStores.Memories.Create()` and `.Retrieve()`. Each of the two languages calls `.Update()` and spells the fields `Path` and `Content`.

**Quote the namespace that matches the reader's SDK.** The methods `create()`, `update()` and `retrieve()` hang off each of these:

- TypeScript: `client.beta.memoryStores.memories`
- PHP: `$client->beta->memoryStores->memories`
- Rust: `client.beta().memory_stores().memories()`
- Java: `client.beta().memoryStores().memories()`
- Ruby and Python: `client.beta.memory_stores.memories`

**Give operators the terminal form.** The `ant` CLI uses the same three verbs after one prefix:

```
ant beta:memory-stores:memories create
ant beta:memory-stores:memories update
ant beta:memory-stores:memories retrieve
```

The CLI separates `memory-stores` with a hyphen, which differs from both the underscore and the camel-case spellings in the SDKs.